Listing pods, fetching a container's logs and applying a manifest are the three cluster operations used to illustrate a skill cooperating with an MCP server in plugin-dev's advanced plugin example (anthropics/claude-plugins-official). Each goes through the sample plugin's kubernetes MCP server:

```javascript
const pods = await tools.k8s_list_pods({ namespace: 'default' })
const logs = await tools.k8s_get_logs({ pod: 'api-xyz', container: 'app' })
const result = await tools.k8s_apply_manifest({ file: 'deployment.yaml' })
```

These calls appear in the Kubernetes Operations skill, which belongs to the sample plugin named enterprise-devops.